`/seer` is a command provided by the Sentry plugin for Claude Code, the plugin that connects Claude Code to a user's Sentry environment. The command is followed by a query in natural language. The plugin's marketplace listing gives two sample queries, "What are the top errors in the last 24 hours?" and "Show me unresolved issues assigned to me." The first is entered like this:

```
/seer What are the top errors in the last 24 hours?
```